Two decisions belong before any research is handed to an AI: how the collaboration will work, and which data the scientist is comfortable letting the AI see. Settling both produces a plan and a set of personal sharing rules. In AI Fluency for Scientists, a beta course on Claude Academy, this preparation is the subject of the part titled "Lay the groundwork."